Setting up a fresh organization, and making no statement that the present one is clear of protected health information (PHI), is the course for a Claude customer that holds two arrangements at once: Legacy Zero Data Retention (ZDR) and a Business Associate Agreement (BAA) with Anthropic. Such a confirmation shouldn't be given through the account team, nor in Anthropic's Verification Portal. The new organization is where the company uses Enterprise Frontier Safeguards (EFS), which is in beta.